**Can I sign in as admin in one tab and run my requests in another?**

*I like one terminal tab for auth and my everyday dev tab for scripts. Targeting the Claude Admin API's federation endpoints.*

Keep both in a single shell. The sign-in sequence for the latest `ant` CLI changes environment variables, so the requests must come from the shell where you ran it, and that should be a shell reserved for administration instead of your dev tab.

```bash
ant profile list
unset ANTHROPIC_API_KEY
ant auth login --profile admin --admin
export ANTHROPIC_AUTH_TOKEN=$(ant auth print-credentials \
  --profile admin --access-token)
```

In order, these show your profiles, remove the API key variable, sign in under a separate `admin` profile with the `org:admin` scope, and export the access token. The login also makes `admin` the active profile for your other shells until you switch back.